**The `/model` command in Claude Code**

`/model` can be run at any moment in a Claude Code session and does three jobs: it shows which model is in use, lists the models available to your account, and lets you switch between them.

```
/model
```

Exact model names, versions, and availability change over time. For that reason, the output of `/model` is always the source of truth about what your own account can use.